**Which token do I send on Google Cloud to list session resources?**

*My Anthropic API key, or something from gcloud?*

Anthropic's example for Google Cloud (Anthropic managed) uses an access token printed by gcloud. The command `gcloud auth application-default print-access-token` runs inline, and its output becomes the bearer token. The whole request for the beta List Session Resources endpoint of Managed Agents reads:

```bash
curl https://claude.googleapis.com/v1/projects/$ANTHROPIC_GOOGLE_CLOUD_PROJECT/locations/global/workspaces/$ANTHROPIC_GOOGLE_CLOUD_WORKSPACE_ID/invoke/v1/sessions/$SESSION_ID/resources \
    -H 'anthropic-version: 2026-10-21' \
    -H 'anthropic-beta: managed-agents-2026-04-01' \
    -H "Authorization: Bearer $(gcloud auth application-default print-access-token)"
```

Alongside the `Authorization` header, the call sends the version `2026-10-21` in `anthropic-version` and the beta value `managed-agents-2026-04-01` in `anthropic-beta`.